# Worked Example: A Long Division Draft Under k12-lesson-plan-creation

Suppose a teacher writes, "I'm teaching long division to 5th graders," mentions no curriculum, and chooses the quick draft, a chat preview offered before documents are built. The Learning Commons Knowledge Graph connector is available. Here is how the rules in Anthropic's `k12-lesson-plan-creation` skill (anthropics/k12-teacher-skills) apply.

**Using curriculum materials.** The skill's copyright guardrail lets Knowledge Graph curriculum materials inform structure, scope, text selection, phenomenon selection, problem context and lesson-arc design, and nothing more. Claude can let them shape the arc of the division lesson, but it has to write original content. Verbatim reuse is barred for student-facing text, teacher notes, comprehension questions, investigation prompts, discussion questions, activity narratives and problem contexts.

**Naming the curriculum.** IM (Illustrative Mathematics) is the skill's example of a source curriculum for math, as OpenSciEd is for science. This teacher is not curriculum-confirmed for IM, so if the loaded math reference identifies it, the name stays out of the draft, every chat message, and the headers, footnotes, rationale sections and facilitation notes of the later documents. The graph's data informs the design uncited.

**Laying out the draft.** The first line gives grade 5, long division and the anchor standard, as a code with a gist of ten words or fewer. A summary of at most 3 sentences follows. Each phase then gets one bullet with its name, minutes and a line on what happens. The draft also shows the actual student tasks at a glance, the exit ticket, and the prerequisite skills or key vocabulary it assumes, which lets the teacher spot a mismatch with the class. Names of phases, tasks, tiers and sections match those the final plan will use.